The IP allowlist (beta) accepts comma-separated input in both Claude Platform and Claude Enterprise organizations. After clicking **Add entry** (Claude Console) or **Add IP range** (claude.ai), type one or more addresses or ranges with commas between them, such as `203.0.113.5, 2001:db8::/32`, and press Enter. The full list can hold up to 1,000 entries.